**Does a Claude moderation call need a system prompt or a multi-turn setup?**

*I expected to split the rules and the post across several messages.*

Anthropic's Python moderation examples don't split them. The complete assessment prompt, meaning the instructions, the message under review, the unsafe categories and the JSON format, goes into one user message:

```python
client = anthropic.Anthropic()

response = client.messages.create(
    model="claude-haiku-4-5-20251001",
    max_tokens=200,
    messages=[{"role": "user", "content": assessment_prompt}],
)
```

Here `assessment_prompt` is the string you built for the post. The model ID `claude-haiku-4-5-20251001` selects a Haiku model, chosen for lower costs, and `max_tokens` is set to 200. Both the binary violation check and the risk-level variant send their requests with this identical call.